Two things can end the event loop over a stream in the Claude API Rust SDK: the stream runs out of events, or an error occurs. A single line covers both. The pattern `Some(event)` stops matching once the stream is finished, and `?` passes an error up to the caller. The method in that line is `try_next()`, called on a variable declared with `let mut stream`.

```rust
let mut stream = client.messages().create_stream(params).accumulate().await?;
while let Some(event) = stream.try_next().await? {
    if let Some(text) = event.text_delta() {
        print!("{text}");
    }
}
```